Nine subjects in an Expensify account can be asked about directly from Claude: expenses, reports, reimbursements, receipts, trips, chats, tasks, invoices, and spending trends. A user might ask about a reimbursement, for example, or about a trip. The condition is that Claude has first been connected to the account, and the connection is made through the Expensify MCP server, which appears in the Claude marketplace under the name Expensify.